One hour (3600 seconds) is the default limit on how far apart `iat` and `exp` may be in an assertion from a federation issuer managed by the Anthropic Terraform provider. The limit can be set as low as 1 second or as high as 176400 seconds, or 49 hours. Both `iat` and `exp` have to be present, and leaving out `iat` gets the assertion rejected. On `anthropic_federation_issuer`, the optional argument holding this limit is `max_jwt_lifetime_seconds`.

```terraform
resource "anthropic_federation_issuer" "example_federation_issuer" {
  issuer_url               = "https://token.actions.githubusercontent.com"
  name                     = "github-actions"
  max_jwt_lifetime_seconds = 176400
}
```